**Changing the beta can change a fallback's speed**

An unchanged fallback list can behave differently after only the beta is swapped. Take a fast mode request on the Claude API whose server-side fallback entry has a null speed. One beta ignores the null, as though `speed` were absent, so the fallback model runs fast whenever fast mode is available and has room; that one is `server-side-fallback-2026-06-01`. The other reads the null as an instruction to use standard speed, and its name is `server-side-fallback-2026-07-01`.